**New to the Claude API here. People keep mentioning a "beta header" for fallback credit. What is that, and can I skip it?**

You can't skip it. On Claude Platform, a beta header opens up experimental features and new model capabilities before they join the standard API. Fallback credit is one such feature: it's in beta on the Messages API for select models, so it needs a header.

The feature itself reduces what you pay when you retry a refused request on another model, by letting the retry redeem a token from the refusal. If you write that retry yourself, send `fallback-credit-2026-07-01` on the original request and again on the retry, and include the refusal's `fallback_credit_token` in the retry.